**Automatic model switches and effort level**

An automatic model switch after a flagged message moves a Claude Code session to a different model. Version 2.1.287, released October 1, 2026, changed what such a switch does to effort: it began keeping the user's current effort level. The new model's default effort level no longer replaced the one in use.